**Q: The Google Docs Skills plugin in the Claude marketplace shows "Verified." That means Anthropic built it, right?**

No, Anthropic isn't the maker. Google Docs Skills - Automations.app is made by Automations.app, and "Verified" is the developer tier shown on its Claude marketplace listing. The marketplace explains the label this way: "Verified plugins come from developers whose identity Anthropic has verified." The definition concerns the developer's identity. For this plugin, which bundles 12 Google Docs skills, it means Anthropic has verified who the developer, Automations.app, is.